**`query()` for a one-shot prompt**

`query()`, the V1 interface of the TypeScript Agent SDK, runs a one-shot prompt when given a string as `prompt` and a model inside `options`. Its return value is iterated with `for await`. The answer is in `msg.result` on the message whose `type` is `"result"` and whose `subtype` is `"success"`.

```typescript
import { query } from "@anthropic-ai/claude-agent-sdk";

const q = query({
  prompt: "What is 2 + 2?",
  options: { model: "claude-opus-4-7" }
});

for await (const msg of q) {
  if (msg.type === "result" && msg.subtype === "success") {
    console.log(msg.result);
  }
}
```